Priya, a backend engineer, has cloned Anthropic's anthropics/claude-quickstarts GitHub repository and rewritten part of the code in its computer-use-best-practices folder. Before she goes further, she wants to check that her edits haven't broken anything that used to work.

The project ships a test suite, and one command runs it:

```bash
python -m pytest
```

Editing is expected here. The computer-use-best-practices project is a reference implementation of Claude computer use on macOS, meant to be read, understood and modified for a reader's own use case, not imported as a library or treated as a production-ready SDK. For Priya, `python -m pytest` is the way to exercise the existing tests after each round of changes.